Rate limiting in Claude Managed Agents, a beta feature of Claude Platform, is applied per organization. The endpoints fall into two groups, and each group has its own limit. Create endpoints, such as those that create agents, sessions and environments, accept 300 requests per minute. Read endpoints, such as retrieve, list and stream, accept 1,200 requests per minute. Both figures describe what one organization may send.